An `instanceof Anthropic.APIError` test in the `catch` block around a streaming beta tool runner (Claude TypeScript SDK, `@anthropic-ai/sdk`) identifies errors to rethrow. Two failures do not match that class: tool-input JSON that cannot be parsed, and a connection that drops mid-stream. Both are handled by re-issuing the turn with a fresh runner, under a cap on consecutive failures tracked here by `attempt`.

```typescript
try {
  for await (const messageStream of runner) {
    await messageStream.finalMessage();
  }
} catch (err) {
  if (err instanceof Anthropic.APIError || attempt >= 2) throw err;
  runner = client.beta.messages.toolRunner({ ...runner.params });
}
```